**Why some usage is missing from per-user totals**

Code Review usage and Claude Tag (Claude in Slack) usage in Slack channels have no user account attached, so a report built around users cannot list them. Claude Tag one-to-one direct messages are a partial exception: they appear with product `claude-tag` if the member has connected a Claude account, and not otherwise. These rules describe the legacy Claude Enterprise endpoint `GET /v1/organizations/analytics/user_usage_report` in the Claude API. To see all usage split by product, request `GET /v1/organizations/analytics/usage_report` and pass `group_by[]=product`.